**`.claude-plugin/plugin.json`: manifest rules**

`.claude-plugin/plugin.json` is the plugin manifest, and each plugin or version uploaded through the Plugins API (Claude Enterprise organizations only) must contain exactly one. It has to declare a `name` of at most 64 characters, built from lowercase letters of any alphabet, digits and hyphens. Uppercase letters, spaces, underscores and other punctuation are rejected. `displayName` may be up to 64 characters long, and `description` up to 500. A minimal manifest:

```json
{
  "name": "release-notes"
}
```